An engineering manager has a team on a Team plan working in different ways: some in a terminal, some leaving tasks running in the background, and two using the desktop app over SSH. He wants to know which of them get the shorter wait when long Claude Code conversations are summarized.

The feature is precompute compaction, where Claude Code summarizes the conversation in the background ahead of automatic compaction. It can run on four plans: Pro, Max, Ultra and Team. The supported session types are interactive terminal sessions, background sessions, and the desktop app's local, SSH and WSL sessions, so all of his team's setups are covered. One more condition applies, which is that it requires feature-flag fetching. Each background summary also counts toward usage.